**Describing a step in an MCP Inspector load mix**

To make one request type run more often in a load test, give it a larger positive number as `weight`; leaving that out means `1`. To set the request's `_meta`, use `meta`. Arguments for a tool or a prompt go in `args`, and a label goes in `name`. All four are optional, unlike `method` and its target (`tool`, `uri` or `prompt`). Steps built this way form the `--load-scenario` file, as a bare array or wrapped in `{ "steps": [...] }`.

```json
[
  { "name": "search", "method": "tools/call", "tool": "search", "args": { "query": "mcp" }, "weight": 7 },
  { "method": "prompts/get", "prompt": "summarize", "args": { "style": "short" }, "weight": 1 }
]
```